An insurance-quote comparison tool gave an odd ranking during testing, and the developer opened his logs to see how Claude Fable 5 had weighed the options. There was no readable reasoning in them at all.

Nothing was broken. On Claude Fable 5 and Claude Mythos 5, launched June 9, 2026, the `thinking.display` setting defaulted to `"omitted"`. Claude Opus 4.8, Claude Opus 4.7 and Claude Mythos Preview had the same default. Readable text had to be requested by setting `display` inside the request's `thinking` object:

```
display: "summarized"
```

With that value, responses included readable thinking summaries, which the developer can log next to each ranking. He should treat them as summaries. On Claude Fable 5 and Claude Mythos 5 the raw chain of thought was never returned, whichever display value the request used.